Across the Opus, Sonnet and Haiku families, these Claude models support structured outputs, meaning JSON outputs (`output_config.format`) and strict tool use (`strict: true`):

- Opus: Claude Opus 5.6, Claude Opus 5.5, Claude Opus 5 and Claude Opus 4.8
- Sonnet: Claude Sonnet 5.6, Claude Sonnet 5.5 and Claude Sonnet 5
- Haiku: Claude Haiku 5.5 and Claude Haiku 4.5

Four earlier models have the feature too: Claude Opus 4.7, Claude Opus 4.6, Claude Opus 4.5 and Claude Sonnet 4.6.